`browser.close()` is how TypeScript code ends the life of a browser toolset instance in the Claude SDK, where the toolset class is in beta. Construct the driver, your toolset subclass, then await `close` in a `finally` block. Below, `MyBrowser` is that driver, `backend` your browser automation wrapper and `urlPolicy` your URL check for `navigate`.

```typescript
const browser = new MyBrowser(backend, { urlPolicy });
try {
  // run the loop
} finally {
  await browser.close();
}
```

Python manages the same lifetime with a context manager: `with MyBrowser(backend, url_policy=url_policy) as browser:`.